Suppose you scale the dispatcher and servers of self-hosted Claude Managed Agents to zero replicas on Kubernetes so that you can swap in a restored database, and they come back up on their own. A deployment tool's automated sync, such as Argo CD's, can cause this by reverting your edits. Switch that sync off ahead of the swap. It is safe to switch it on again only after the whole system runs and the source the tool syncs from agrees with what is deployed.